**Worked Example: Revising a Three-Line Trend Chart**

Suppose an analyst using Anthropic's Data Analyst plugin asks Claude for a chart of monthly revenue in three regions. A first draft draws three solid lines told apart only by color, under the title "Revenue by Month". The plugin's data-visualization skill, stored in the anthropics/knowledge-work-plugins repository, gives the grounds for revising it.

**Separating the series.** The skill says never to rely on color alone to distinguish series. Its remedies are pattern fills, different line styles (solid, dashed, dotted) or direct labels. For lines, one region can stay solid while the others become dashed and dotted, or each line can carry its region's name.

**Choosing colors.** The skill's recommended colorblind-friendly palette comes from seaborn: `sns.color_palette("colorblind")`.

**Sizing text.** Labels need at least 10pt and titles at least 12pt. The size values in the skill's own style setup sit at or above those numbers, as this excerpt shows:

```python
import matplotlib.pyplot as plt

plt.rcParams.update({
    'axes.titlesize': 14,
    'axes.labelsize': 11,
    'xtick.labelsize': 10,
    'ytick.labelsize': 10,
    'legend.fontsize': 10,
})
```

**Running the checklist.** Before sharing, the skill lists six checks. The line styles satisfy the first, that the chart works without color. The sizes address the second, text readable at standard zoom. The third requires a title that describes the insight, not just the data, so "Revenue by Month" must be rewritten around what the data shows. The remaining three call for axes labeled with units, a clear legend that does not obscure data, and a note giving the data source and date range.